**Q: We're choosing a Claude plan for a life sciences organization. What separates Team from Enterprise?**

As listed on Anthropic's Claude for Life Science Teams page, the Team plan includes life sciences plugins and skills, file creation (docs, slides, spreadsheets and PDFs), single sign-on (SSO), central billing and administration, Claude Code, and life sciences guides and docs.

Enterprise includes everything in Team and adds:

- more usage
- HIPAA-ready infrastructure, at added cost
- an enhanced context window
- a Compliance API for observability and monitoring
- SSO and domain capture
- custom data retention controls

Usage limits apply, and Anthropic notes that prices and plans can change at its discretion.